The Claude desktop app and the Claude mobile app can be paired with each other. Once they are paired, a user can share a task from their phone, and Claude can get started on it in Cowork on the desktop. Anthropic's Claude download page calls this capability "Hand a task to your desktop."